**Briefing: Content Standards for Initiation Reports**

**Subject:** The Content Quality requirements in the quality checklist of the initiating-coverage skill, found in the equity-research plugin of Anthropic's anthropics/financial-services GitHub repository.

**Investment thesis.** An initiation report needs 3-5 clear thesis pillars. Every pillar is backed by specific data and has its financial impact quantified. Catalysts are identified along with their timelines.

**Depth of analysis.** The checklist asks for a comprehensive analysis of the business model and a detailed competitive assessment. Financial trends are analyzed over 3-5 years. The report identifies and quantifies 8-12 risks, and it analyzes the management team at 300-400 words per executive.

**Assumptions.** All assumptions are documented in 2,000-3,000 words, and each one carries a specific quantification. Four groups are named: revenue growth by category and geography, margins (with a bridge showing their drivers), working capital, and capital expenditure (CapEx).

**Scenarios.** Scenario analysis takes 1,500-2,000 words across three cases, and each case has its own requirement:

| Case | What it must contain |
|---|---|
| Bull | Specific parameters and catalysts |
| Base | A detailed rationale |
| Bear | Specific triggers |

A probability assessment accompanies each of the three scenarios.

**Where quantification is required.** The checklist attaches that demand to the thesis pillars, the risks and the assumptions alike, so a report that names ten risks without quantifying them has not met the risk item.